The `model` parameter in a request to Claude in Microsoft Foundry takes the deployment name, which is not necessarily the model ID. A deployment is the model instance that you call through the API, and its name matches the model ID by default. Custom-named deployments, created in the Foundry portal, let you manage different configurations, versions or rate limits. This Python call uses an existing `AnthropicFoundry` client and a custom name:

```python
message = client.messages.create(
    model="my-claude-deployment",
    max_tokens=1024,
    messages=[{"role": "user", "content": "Hello!"}],
)
```